One variable called `id` feeds every URL in a film post-production house's admin tool, which shows Claude Enterprise connectors alongside the people who asked for new ones. A code reviewer asks whether all those paths really take the same value, and whether a separate user lookup is needed to print names.

The Admin API's Connectors API (in beta for Claude Enterprise, unavailable with HIPAA readiness enabled) uses two identifiers. Paths under `/v1/organizations/connectors` take `{connector_id}`, which is a connector's `id`. Paths under `/v1/organizations/connector_requests` and `/v1/organizations/connector_request_blocks` take `{directory_connector_id}`, which is the `directory_connector.id` of a request or block. The tool should hold them in separate variables.

The extra lookup can go. Any entry that names a member already carries the user ID, name and email address. Reads need `anthropic-beta: ce-connectors-2026-09-16`, and a Compliance Access Key needs `read:compliance_org_data` with the Compliance API on.